**Q: I saw something called DataHub Skills in the Claude marketplace. What is it for?**

DataHub Skills is a plugin listed at claude.com/marketplace/plugins/datahub-skills. Its listing describes it as a "DataHub development and interaction toolkit" and names seven areas that its skills cover: connector planning, PR review, catalog search, metadata enrichment, lineage tracing, data quality management and connection setup. Some of these serve people who build DataHub connectors, namely planning and pull request review. Others serve people who work with a DataHub catalog, such as searching it, enriching its metadata or tracing lineage. The plugin delivers these capabilities through skills, slash commands and agents.